Four Claude plans, Free, Pro, Max, and Ultra, were named in the Claude changelog on December 17, 2026 as receiving a beta rollout of dictation into other apps. The dictation works through Claude Desktop on macOS, on Windows, and on Linux with X11. The name of this Claude Desktop feature is quick write.